**`make reset`**

`make reset` is the command for resetting everything in the archived anthropics/riv2025-long-horizon-coding-agent-demo repository.

```bash
make reset
```

It deletes the `agent-runtime` branch both locally and remotely, along with all open `agent-building` issues. Three SSM parameters are deleted as well: `/claude-code/current-issue`, `/claude-code/session-id` and `/claude-code/infra/deploy-state`. The command also empties the S3 buckets and invalidates the CloudFront caches. The onboarding guide warns against keeping anything of value on `agent-runtime`, since that branch is ephemeral.